For regulatory research on children's digital safety, the Claude marketplace includes an assistant from the company k-ID. It appears among the marketplace's plugins at https://claude.com/marketplace/plugins/neimo, and from that page it can be added to Claude. This k-ID regulatory research assistant is called neimo., spelled with a lowercase first letter and a closing period.